Intuit QuickBooks in Claude has several settings that let Claude make changes in QuickBooks without asking each time: selecting "Always allow," selecting "Allow for all scheduled runs," or using Auto or Skip mode. "Always allow" is also offered for actions that send or delete items. On Team and Enterprise plans, Owners and Primary Owners can limit it. The plugin is available in the United States on web and desktop.